# Four pieces of hand-written code the Anthropic Rust SDK replaces

A team moving from raw HTTP calls to the Anthropic Rust SDK (beta; minor releases before 1.0 can include breaking changes) can retire several helpers.

**The JSON schema for each tool.** The `schemars` crate derives the schema from a Rust type and its doc comments:

```rust
#[derive(serde::Deserialize, schemars::JsonSchema)]
struct CheckStock {
    /// The product code to check
    sku: String,
}

let tool = Tool::for_type::<CheckStock>("check_stock").description("Check stock for a product");
```

Calling `.add_tool(tool)` on `MessageCreateParams::builder()` puts the tool in the request.

**The code that asks for JSON and deserializes it.** With the `schemars` Cargo feature on, `parse()` takes the place of `create()`. Claude replies with JSON that matches the named type, and the value arrives in `parsed_output`:

```rust
#[derive(serde::Deserialize, schemars::JsonSchema)]
struct Order {
    product: String,
    /// Unit price in dollars
    price: f64,
}

let reply = client.messages().parse::<Order>(params).await?;
let Order { product, price } = reply.parsed_output?;
```

**The buffer that reassembles streamed events.** Placing `accumulate()` ahead of `.await` on `create_stream()` makes the SDK build the message, and `final_message()` hands it over whether or not the events were read in a loop:

```rust
let stream = client.messages().create_stream(params).accumulate().await?;
let message = stream.final_message().await?;
println!("{} output tokens", message.usage.output_tokens);
```

**The sleep between retries.** When the SDK retries a failed request, it picks the pause itself. It waits for the period in the response's `retry-after` header, and otherwise applies a short exponential backoff.

The first two replacements need these dependencies:

```bash
cargo add anthropic schemars serde --features anthropic/schemars,serde/derive
```